# Audit checklist: who a Claude Tag subject rule really admits

A system connected to Claude Tag through Federated agent access authorizes requests by the `sub` claim, or subject, in Claude's identity token. The subject names an agent within an organization. Use these checks when reviewing such rules.

**Does the rule assume one agent per channel?** Normally a Claude Tag agent belongs to one Slack channel. Exceptions exist, such as a public channel shared with another workspace in the Enterprise Grid.

**Is the pinned channel public and shared inside the Enterprise Grid?** After that kind of sharing, the channel's agent ID is available to other sessions, including sessions in other public channels shared in the same manner. A rule written for that agent's subject admits tokens from every one of them, which is wider than the channel the author may have had in mind.

**Has the channel been deleted and created again?** Recreation produces a new agent with a new ID. A rule holding the old subject names the previous agent and does not cover the new one.

**Does a gateway treat the Control subject correctly?** The **Connect a gateway** dialog shows a **Control subject**, which identifies a reserved test agent in the organization. The console's connection check sends the gateway a token for this agent. Two requirements apply together:

- The gateway must reply to that token with a 2xx status, or the check cannot pass.
- The gateway must grant that subject no access.

Confirm both, and look closely at broad rules that admit agents across the organization, to make sure none of them ends up granting the test agent access.